# Five wrong assumptions about memory stores in self-hosted Managed Agents

A memory store is a `memory_store` resource attached to a Claude Managed Agents (beta) session and exposed under `/mnt/memory/`. These assumptions fail when the environment is `self_hosted`.

**"Self-hosted environments reject all resources."** The 400 message suggests as much: "Environment env_... is a self-hosted environment. `resources` are not supported with self-hosted environments." It is returned for `file` and `github_repository` resources. `memory_store` is accepted, and it is the only type that is.

**"The store is a live mount."** That describes `cloud`, where Anthropic mounts the store at `/mnt/memory/<name>/` over FUSE. In a self-hosted sandbox, the SDK's `EnvironmentWorker` downloads each store to `/mnt/memory/<store-name>/` and syncs on an interval.

**"Any worker will do."** Memory support belongs to `EnvironmentWorker` in Python, TypeScript and Go. The `ant` CLI worker leaves stores unmounted, and the C#, Java, PHP, Ruby and Rust SDKs do not offer the feature.

**"The Console form shows no memory option, so deployments can't have one."** A deployment aimed at a self-hosted environment obeys the same rule as a session: memory stores are allowed and other resources are not. The Console deployment form doesn't offer them for such deployments, so attach the store through the API or an SDK.

**"It works on every platform."** Claude Platform on AWS rejects, at session create, a memory store on a self-hosted environment. Claude Models on Google Cloud (Anthropic managed) doesn't support that combination either. On both platforms, `cloud` environments attach memory stores in the normal way.